**Files or code for an SDK application?**

Mei-Ling leads a small team shipping a Python service on the Claude Agent SDK. One engineer wants to describe their helper agents in markdown files under `.claude/agents/`. Another wants them written in the application code. She has to pick a convention.

Both approaches create subagents, the separate agent instances that a main agent spawns for focused subtasks, and a built-in `general-purpose` subagent exists as a third option. For SDK applications, the recommended choice is programmatic definition: declare subagents directly in code with the `agents` parameter of the `query()` options.

```python
from claude_agent_sdk import ClaudeAgentOptions, AgentDefinition

options = ClaudeAgentOptions(
    agents={
        "doc-reviewer": AgentDefinition(
            description="Reviews documentation files for errors.",
            prompt="You are a documentation review specialist.",
            tools=["Read", "Grep"],
        ),
    },
)
```

Mei-Ling adopts this as the team standard and passes `options` to `query()`.